**Are small history edits harmless?**

*I assumed only big rewrites matter. My Claude Fable 5.1 harness adds a reminder each turn and removes it later, and sometimes tweaks the system prompt. Surely that's safe?*

It isn't. The Claude API's prefix check accepts a thinking block (reasoning from an earlier turn) only if nothing before it has changed, and both of your habits change something. Three common patterns fail the check:

- adding per-turn reminders and taking them out again
- swapping older turns for summaries in place
- altering the system prompt partway through a session

Each one has a second cost. The prompt cache is invalidated starting at the point you changed, so everything from there onward loses its cached state.